**Q: "Narrative arc" sounds abstract to me. Does the QuickDesign skill show what one looks like in practice?**

It does, using an editorial perfume promo with three options across the open, reveal and close segments. In the gaze arc, the subject looks off-camera, slowly turns to lock eyes with the lens, then holds the gaze with a slight smile. In the prop-interaction arc, a crystal sits between the teeth, the subject bites down so it cracks and chews the fragments, and the close shows an empty mouth, a slow swallow and a faint smile. In the product arc, there is no bottle at first, then it enters frame from below near the lips, and finally it is held at the chest with the label readable. The skill says to pick one.